A failed test can be traced to one of three places in this evaluation setup: Claude's reasoning, the context Claude was given, or the execution downstream. The tracing comes with automated pipelines that hold Claude's output against known-correct answers stage by stage and examine the structured plan as well as the final computed result. No prompt change, context modification or model upgrade reaches production until it has been run against thousands of cases. This is the testing practice of Kepler, which builds the Kepler Finance research platform for financial services.